The explicit-dependency pattern for Agent Skills, which are instructions for Claude kept in `SKILL.md`, has two steps in a fixed order: give the install command, then show the code that uses the package. For the Python package `pypdf`, the instruction opens with "Install required package: `pip install pypdf`" and continues with:

```python
from pypdf import PdfReader
reader = PdfReader("file.pdf")
```

Runtime installation works on claude.ai, which can install from PyPI. The Claude API has no runtime package installation, so availability should be verified.